An engineer who has to load per-project usage and cost into an internal system needs the data through code, and so may a finance team that charges claude.ai project work to cost centers or client-matter numbers. Ranking projects by cost, or looking at one project or one code alone, draws on the same data. For Claude Enterprise organizations only, these needs point to the beta reports by project and project tag (a label set on a project) in the Usage and Cost Analytics API.